**Bug report: Claude asked for three lookups over a turn that paused twice, but my handler ran only one. It reads `tool_use` blocks from the final response.**

The handler is looking in too narrow a place. A turn that uses Resumable Messages (beta) can span several responses, and its client tool calls can be spread across them. When `stop_reason` finally is `tool_use`, gather the `tool_use` blocks from every response of the turn and run them all, except the skipped calls.

In your case the other two lookups likely arrived in the responses that paused. The final response can even hold no `tool_use` block at all, so accumulate complete blocks as each response arrives and draw the calls from that collection.